**Prefixing wrapped tools with `mcp__`**

*These tools come from an MCP server, so I planned to name them `mcp__inventory_lookup` and so on. That's the convention, right?*

Not for custom tools. In Claude Managed Agents (beta), `mcp__` and `ant__` are reserved prefixes, and a custom tool's `name` cannot use either one, even when the tool wraps an MCP server. Something like `inventory_lookup` or `inventory-lookup` works.

The rest of the naming rule: the name is 1–128 characters long, contains only letters, digits, underscores and hyphens, and is unique within the agent. It also cannot match a built-in agent tool such as `bash` or `read`, so a server tool with one of those names has to be renamed before you declare it.